**Q: Who turns on the HIPAA configuration for an Azure subscription running Claude in Microsoft Foundry, and where are the requirements written down?**

Request it through your Anthropic account team. The HIPAA configuration is enabled on the Azure subscription, and it's one requirement for HIPAA readiness, the arrangement for organizations that handle protected health information (PHI). The others are a Business Associate Agreement (BAA) with Anthropic and, for deployments hosted on Azure, a BAA with Microsoft.

Requirements and covered features are in the HIPAA Implementation Guide at https://trust.anthropic.com/resources. Keep in mind that HIPAA readiness excludes Claude Code through Microsoft Foundry, so PHI must stay out of those sessions, and check the other exclusions before sending PHI.